A florist's order-tracking agent already lists Slack's tool server in its definition, yet the developer has nowhere put the shop owner's login. She wants to know what to do, and in what order.

Claude Managed Agents keeps auth for MCP servers out of the agent and in a vault, a container for credentials. In the Ruby SDK (under `client.beta`) there are three steps: create the vault, add a credential to it, and attach the vault when creating the session.

```ruby
vault = client.beta.vaults.create(
  display_name: "Alice",
  metadata: {external_user_id: "usr_abc123"}
)

credential = client.beta.vaults.credentials.create(
  vault.id,
  display_name: "Alice's Slack",
  auth: auth
)

session = client.beta.sessions.create(
  agent: agent.id,
  environment_id: environment.id,
  async_tools: {type: "enabled"},
  vault_ids: [vault.id]
)
```

The `auth` variable is a hash with `type: "mcp_oauth"`, `mcp_server_url`, `access_token`, `expires_at` and `refresh`. Both later steps use `vault.id`, which is why the vault comes first.